**As an edtech product person, I wonder whether Solvely's interactive features changed learning speed or engagement. What do they claim?**

Both, according to Solvely.ai co-founder Richard Zhang in Anthropic's case study. On speed, he relays what users say: concepts that usually take three to five days to understand from textbooks are grasped instantly with the interactive features, which are powered by Claude Sonnet. On engagement, Zhang said users are spending significantly more time on the platform. Those who interact with visualizations spend more time and "feel empowered to learn anything," which leads them to ask more questions and seek additional support. Zhang says this drives engagement and retention.